Telling the investigator that study documents no longer have to be kept is the sponsor's responsibility, and, where applicable, the sponsor's written consent is needed before any records are destroyed. That allocation of duties is sample language meant as a guide to be adapted to each trial. It closes the example text on records retention (10.1.9.2) in the clinical protocol template that Anthropic's anthropics/healthcare repository includes with its clinical-trial-protocol skill.